**Is there a quick API check for a grant credential?**

Not through the endpoint that validates OAuth credentials. A developer on self-hosted Claude Managed Agents who points it at a newly added grant credential gets `400` back, because that endpoint can't test this credential type. Real sessions, their events and the servers' logs are what verify the setup. The credential type in question is `wag`, which workload authorization grants (beta) use so that the server obtains an OAuth access token for each agent.